`helm upgrade` and `kubectl port-forward` each have a caveat when you upgrade self-hosted Claude Managed Agents on Kubernetes. The usual `helm upgrade` of the server chart doesn't start stopped servers in a deployment that uses autoscaling. Those servers need a separate two-step procedure for autoscaled servers. As for `kubectl port-forward`, if that is how you reach your server, restart the command once the server chart and sandbox chart upgrades are done.